In Claude Desktop on third-party (3P), Claude ordinarily builds a design or a slide deck with the default design system or with the one that the user requests; a design system holds brand and style templates. When design systems are turned off, the organization's default and the user's own default both go unapplied, and selecting a design system for a conversation isn't possible. Only conversations that were already using one continue with it. Administrators produce this state with `artifactsDesignSystemsEnabled` set to `false`, on Claude Desktop 19.9903.0 or later.